**The `/workspace` volume in self-hosted Claude Managed Agents**

`/workspace` is backed by a per-session volume when self-hosted Claude Managed Agents runs on Kubernetes. With the Helm chart's default values, the volume's size is 10 GiB. It isn't tied to the lifetime of the session's sandbox pod, where the agent's shell and file tools run. After that pod goes away, the volume remains, and the next message sent to the session finds the same files.